**How long can we hold on to the profile details from Sign in with Claude, and which agreement says so?**

Section 2 of Anthropic's Linked Identity Terms covers this. It applies to Sign-In Data, such as the user's name and email address. You must delete that data within 30 days after the user's account with you closes or at the user's request, unless law requires you to keep it.

The same section sets duties at the start. You must maintain a privacy policy that covers Sign-In Data, and you present that policy and your own terms to the user before you create an account for them. Sign in with Claude is itself a beta service.